# How Claude Code reaches a cloud provider through an LLM gateway

An LLM gateway is a proxy that an organization runs between Claude Code and the model provider. When the gateway fronts a cloud provider, Claude Code takes the gateway's address from a provider-specific base URL variable, set in place of `ANTHROPIC_BASE_URL`. Examples are `ANTHROPIC_BEDROCK_BASE_URL`, `ANTHROPIC_VERTEX_BASE_URL` and `ANTHROPIC_FOUNDRY_BASE_URL`.

This setup has a narrow condition. It applies only when the gateway team specifically named Amazon Bedrock, Google Cloud's Agent Platform, Microsoft Foundry or the Claude Platform on AWS. A developer whose verification request to the gateway already returned JSON can skip it.

Two separate credentials can be involved. The first belongs to the cloud provider, and the gateway holds it. For Amazon Bedrock, Agent Platform and Claude Platform on AWS, a skip-auth variable such as `CLAUDE_CODE_SKIP_BEDROCK_AUTH=1` or `CLAUDE_CODE_SKIP_VERTEX_AUTH=1` therefore tells Claude Code not to sign requests with cloud credentials.

The second is the gateway's own token, which some gateways require. On those same three providers it goes in `ANTHROPIC_AUTH_TOKEN` and travels as an `Authorization: Bearer` header. A credential in another scheme or header goes in `ANTHROPIC_CUSTOM_HEADERS`. In both cases the skip-auth variable has to stay set. Without it, Claude Code removes any `Authorization` header that would have come from `ANTHROPIC_AUTH_TOKEN`, from `ANTHROPIC_CUSTOM_HEADERS`, or from an `apiKeyHelper` (a command that fetches the credential).

Microsoft Foundry follows a different pattern. The gateway's credential is placed in `ANTHROPIC_FOUNDRY_API_KEY`, and Claude Code delivers it in the `x-api-key` header:

```bash
export ANTHROPIC_FOUNDRY_BASE_URL=https://llm-gateway.example.com/foundry
export ANTHROPIC_FOUNDRY_API_KEY=sk-gateway-key
export CLAUDE_CODE_USE_FOUNDRY=1
```